**The `async_tools` parameter**

`async_tools` is a session creation parameter in Claude Managed Agents (beta). Setting it to `{"type": "enabled"}` turns on async tools, which let the agent keep working while its tool calls run. The Java and PHP SDKs call it `asyncTools`, and the C# and Go SDKs call it `AsyncTools`. In the Python SDK:

```python
session = client.beta.sessions.create(
    agent=agent.id,
    environment_id=environment.id,
    async_tools={"type": "enabled"},
)
print(session.id, session.async_tools.type)  # sesn_01... enabled
```

The returned session reports the setting in `session.async_tools.type`, which reads `enabled`.